`output_config.effort` takes over the job of `budget_tokens` when Messages API code moves from Claude Sonnet 4.6, Sonnet 4.5, Sonnet 4 or Haiku 4.5 to Claude Sonnet 5.6. It works together with adaptive thinking, in which the model determines when and how much to think. No fixed mapping links a budget to an effort level, so try two or three levels, beginning with `medium`. Thinking text also needs a setting of its own: ask for summaries with `display: "summarized"` in the thinking configuration.